During an on-call shift, a reliability engineer at an electronics retailer sees two kinds of failed chats. In one the shopper received a short notice, and in the other the request handler crashed with an exception.

The `shopping_agent_runtime` package in Anthropic's commerce-agents repository treats these cases differently. Three situations end the turn with an `error` event carrying a plain notice: a turn the model declines, a turn past the context window, and a turn that showed nothing. These arrive in the ordinary event stream.

An API or stream error does not become an event inside the runtime. It propagates out of `stream_turn`, the `ShoppingAgent` method that runs a turn. The host application has to catch it and emit an `error` event itself. The engineer's fix is to catch errors around the `stream_turn` loop, following `examples/demo_common/host.py`.